# Questions about user-scoped MCP servers in Claude Code

**I want one MCP server available in every repository on my laptop. Do I add it to each one?**

No. An MCP (Model Context Protocol) server, which links Claude Code to an outside tool, can be added once at user scope and then loads across all your projects on that machine:

```bash
claude mcp add --transport http hubspot --scope user https://mcp.hubspot.com/anthropic
```

**Will my teammates see it?**

They won't. Claude Code keeps a user-scoped server in `~/.claude.json`, private to your user account.

**Is that the file local-scoped servers use too?**

Yes. Local-scoped servers, which load in one project only, are also stored in `~/.claude.json` in your home directory. Despite the shared word, they are not kept in `.claude/settings.local.json`. That file sits in the project directory and holds general local settings.

**A plugin I installed points at `https://mcp.hubspot.com/anthropic/`, with a trailing slash. Do I get two connections?**

You get one, as long as your user-scoped server is enabled. Claude Code matches plugin-provided servers by endpoint, and user scope ranks above plugins. Two URLs count as the same endpoint when the only differences are a trailing slash, the letter case of the scheme or host, or the scheme's default port, such as `:443` on `https`.

**What would make it a second server?**

A different path, a different query string, different userinfo, or a non-default port. With any of those, Claude Code treats the two URLs as two servers.